A wiring fault is a mechanism, such as a memory store or a tool, that is not actually connected end-to-end in the setup an eval exercises. In the `/claude-api hillclimb` workflow, which iterates on a Claude-powered app against a fixed eval, it is the first suspect whenever results come back as though the mechanism does nothing. The conclusion that the model can't do the task waits until the connection has been examined, for example by confirming that the tool shows up in the agent's tool list.